Halfway through an agent's twelve-week training plan, a coach using a fitness app remembers that the client owns only dumbbells. The app's developer assumed that a self-checking job cannot be steered, so his Edit button discards the session and begins again.

That restart is unnecessary in Claude Managed Agents (beta, header `managed-agents-2026-04-01`). The job runs as an outcome: a `user.define_outcome` event gives a description and a rubric, and a grader evaluates the plan against the rubric. While the work progresses, the app can send a `user.message` event to the same session with the coach's note, and the message directs the agent's work.

Such messages are optional. When a coach has nothing to add, the app sends nothing, and the agent keeps iterating by itself until it succeeds or runs out of iterations.